**Getting the server IP for `closed.hosts` when the Service is `cma-onprem`**

*Our self-hosted Claude Managed Agents install on Kubernetes has `earlierNames: true` in the server values. I'm filling in the no-internet config. Where does the address come from?*

The setting `egress.mode: closed` leaves a sandbox with no DNS, so `cma-values.yaml` has to carry your server's IP address. Once the server is installed, this command prints it on an install with the new names:

```bash
kubectl -n cma-server get svc cma-server -o jsonpath='{.spec.clusterIP}'
```

Your case differs. With `earlierNames: true`, the Service is named `cma-onprem`, so substitute that name for the Service name `cma-server` after `svc`. Use `cma-onprem` in the `name` value under `egress.closed.hosts` as well, and put the printed IP in that entry's `address`.